An IT administrator is handed a server log after the company's issue-tracker bot stops working, and he has to tell a removed app from a mistyped secret. The bot is the Linear × Claude Managed Agents bridge from anthropics/claude-quickstarts, which signs in to Linear through an OAuth app. Its setup guide separates three cases.

`Linear refused to refresh the token for org …` means that Linear answered `invalid_grant`, because the workspace uninstalled the app. He reinstalls at `/oauth/authorize`.

`invalid_client` in the log instead means that `LINEAR_CLIENT_SECRET` is wrong.

"Linear rejected the install", shown after approving, is usually caused by `BASE_URL`, the bridge's public address in `.env`, not matching the app's callback URL. The server log holds Linear's response for that case.